# Troubleshooting: the API credits offer doesn't appear on claude.ai

**Symptom.** You expect to claim monthly API credits for the Claude Platform, but you don't see the offer in your billing settings on claude.ai.

**Check the plan.** The credits come with Max, Ultra, and Team plans only, including discounted Team plans. A Pro subscription doesn't qualify, and Free and Enterprise don't either.

**Check how long you have been subscribed.** The offer shows up after seven days on an eligible plan. Its rollout was also staged over a few days, so eligible accounts didn't all receive it at the same moment.

**Check for a recent move to Team.** Switching from Max or Ultra to a Team plan ends the link you had to a Claude Console organization. The team's credits become claimable when the Team plan has been active for seven days, and the person claiming must be an Owner or Primary Owner.

**Check your role.** On Max or Ultra you must be the subscriber, and you claim under **Settings > Billing**. On Team you must be an Owner or Primary Owner, and you claim under **Organization settings > Billing**. The Console organization you link requires the Owner, Admin, or Billing role.

**Check which credit you are looking for.** The Agent SDK credit announced in June isn't available. The monthly API credits are a different offer: they are claimed into a Console organization and cover the Claude API, Claude Managed Agents, and the Claude Agent SDK.

**If everything checks out.** When you are past seven days, on an eligible plan, and in a required role, and the offer is still missing, contact support.